**A session is missing from the list**

You might have `claude` running in a second terminal window, or a session that has spawned subagents or teammates, and find no matching rows in your list of Claude Code sessions. Both cases are expected. The interactive session shows up once you send it to the background, which `/bg` or pressing `←` on an empty prompt does. Spawned subagents and teammates are not shown as separate entries. These rules belong to agent view, opened with `claude agents` and in research preview.